**Blocking one MCP tool and keeping the others**

An agent may need nearly everything a GitHub Model Context Protocol (MCP) server offers, yet should not have `delete_repository`. In the Claude Managed Agents beta, leave `default_config` out of the toolset so that the remaining tools are still available. Then name the unwanted tool in the `configs` array of the `mcp_toolset` and set its `enabled` field to false. As an item of the Python `tools` list:

```python
{
    "type": "mcp_toolset",
    "mcp_server_name": "github",
    "configs": [{"name": "delete_repository", "enabled": False}],
}
```